After six hours of playthroughs, a video-game testing agent on `claude-sonnet-5-5` is running out of room again, and its history already opens with a summary. The developer asks whether summaries pile up and what happens to the reasoning done since the first one.

Compacting again on the Claude API (beta header `compact-2026-09-04`) returns a new compaction block. It covers the old summary together with every message that follows it in the compaction request. Turns the developer leaves out of that request become the new block's kept turns and are sent after it.

Thinking produced while the first block was in place is bound to that block. On `claude-sonnet-5-5`, a model with preserved thinking, it stays valid through later compactions that meet the conditions: a preserved-thinking model runs them, kept turns directly follow the summarized messages unchanged, and `system` and `tools` don't change.